A parts-sourcing assistant for machine shops queries supplier catalogs and then explains which bearing to buy. The explanation types out nicely, and the designer now asks for the catalog rows to fill in line by line too, along with a subagent's shipping notes in the same pane.

The typing effect comes from live previews in Claude Managed Agents (beta), enabled per stream connection with `event_deltas[]`. A preview has a narrow scope: one thread, and text only. It shows assistant text from the thread that the connection is reading. Tool use, tool results and MCP results are never previewed, so catalog rows can't be rendered incrementally this way. Activity on any other thread is also excluded. To show the subagent's notes as they are generated, open a second connection to `GET /v1/sessions/{sid}/threads/{tid}/stream` with `event_deltas[]` set, and run one accumulator instance per connection.